**Clearing old sessions from the list in Claude Code for VS Code**

There are two ways to archive sessions in the Claude Code VS Code extension. By hand, right-click a session in the session list and choose "Archive session", a menu item that arrived with 2.1.261 on September 4, 2026. Automatically, sessions left idle for a set period, 14 days by default, get archived. That second route came with 2.1.265 on September 8, 2026, and is controlled by the setting "Archive inactive sessions".